**Q: We set a spend cap on an organization in Claude for Government. Does activity from people on Anthropic-managed seats eat into it?**

It does not. A spend cap in Claude for Government limits what one organization can spend from its billing account in a 5-hour or 7-day window, and it counts only usage on self-managed seat tiers. That is the usage that draws directly from the account's credit balance.

Usage on Anthropic-managed seat tiers is covered by the seat price and never comes out of the account balance, so it is not counted against a cap. When you choose a dollar amount for an organization that has both kinds of seats, size it for the self-managed usage alone.